**Q: The v1 Zoom Phone Call Logs API and the v1 call log webhooks go away on the same date, right?**

No, the two dates are a month apart. The Zoom Phone deprecation notes in the Zoom plugin, a partner-built Claude plugin in the anthropics/knowledge-work-plugins repository, give a timeline extracted from the docs. It lists full deprecation of the legacy Call Logs API (v1) as April 2026, and full deprecation of the legacy Call Log webhooks (v1) as May 2026. The API date comes first and the webhook date follows. An integration that both queries endpoints such as `GET /phone/call_logs` and listens for events such as `phone.call_log_deleted` has two separate dates to track.